# Reference card: how long things last in a Managed Agents session with async tools

A Claude Managed Agents session created with `async_tools={"type": "enabled"}` lets the agent keep working while tool calls run. The agent starts scripts, and the scripts make the calls. Each moving part has its own lifetime.

| Thing | How long it lasts |
|---|---|
| A `bash` call | About 5 minutes; async tools don't lift the limit |
| A custom tool served by `EnvironmentWorker` or the session tool runner | 325 seconds |
| A custom tool that your own code answers with neither helper | No limit, so longer work belongs here |
| Shell state in a cloud environment | Until the shell restarts, which can happen at any time |
| A background process left by a `bash` call in a cloud environment | It can outlive an interrupt, and it can stop after a few minutes with no calls to the sandbox |
| The wait before an outcome evaluation | Until no script is open or a stop ends the turn |

**The shell.** In a cloud environment, every script on a thread uses that thread's single shell, so a call may have to wait for the running one to finish. The working directory and environment variables can persist from call to call, even between different scripts. The possible restart means that no command should count on them.

**The runtime clock.** Runtime accrues for as long as the session is `running`, which includes time when the agent only waits for a script or for a call that the server runs. A background process doesn't hold the session in `running`. A call that waits on you costs no runtime once nothing else runs and the session is idle. Scripts left open by a refusal or error accrue runtime while they work, and can also accrue it while paused over a lot of unread output, until a `user.interrupt` ends them.